**Q: Explain it to me like I just joined: why would anyone put plugins on a Claude Tag Bundle?**

So that Claude has a team's workflows when that team works with it in Slack. A Claude Tag Bundle is attached to Slack channels and workspaces, and it gives Claude tools in those places. When the Bundle loads a plugin into one of Claude's sessions, the plugin adds components such as skills, hooks, and MCP servers.

Choosing a Bundle's plugins therefore shapes what Claude can use wherever that Bundle is attached. You can manage the list from your own systems through the Claude Tag API, a beta that's available only to Claude Enterprise organizations.